A freelance illustrator has started handing bits of a picture-book commission to AI whenever the thought strikes her, and she wants a repeatable order for making those calls. Claude Academy's AI Fluency for Creative Work course offers one in its Delegation and Diligence lesson. Delegation there has three components, and they are applied in sequence.

She begins with Problem Awareness, which means being clear on the problem she is actually solving before she reaches for a tool. Platform Awareness follows, because she cannot decide what to hand to a tool she does not understand. Task Delegation comes third and assigns the work. For the picture book, she would first state what the commission needs from her, then learn the tool she is considering, and only then decide which tasks, if any, go to it.